**Q: I heard that all traffic from Anthropic comes from fixed IPs, so anything outside the published ranges claiming to be Claude must be fake. True?**

That's too strong. Anthropic's fixed addresses, such as the outbound ranges `160.79.104.0/21` and `153.61.208.0/20`, don't change without notice, but some traffic uses other addresses:

- Claude's hosted browser uses the addresses listed under `Claude-Agent` at claude.com/.well-known/sail, which can change over time.
- On Claude Platform on AWS and some other clouds and regions, some calls come from unlisted addresses that can change.
- OpenTelemetry trace deliveries on Claude Platform on AWS also come from other, changeable addresses.

The opposite inference is limited too. All customers share the fixed outbound ranges, so a match shows that a request came through Anthropic, not who sent it.